Before a capacity review, Marcus, a product analyst at a media company, needs two kinds of answers. He wants to read a handful of individual failed requests from last Tuesday, and he also wants hourly numbers for the whole week broken down by service.

Claude can do both through the Bronto connector. It can discover datasets, inspect their schemas, and search raw telemetry events over any time range, which covers the individual requests. For the weekly numbers it can aggregate with counts, sums, averages and percentiles, and it supports grouping and time bucketing, where results are split into intervals such as hours. Marcus could ask for request counts and a latency percentile grouped by service and bucketed by hour, then ask to see the raw events behind one spike.